**I want to measure prompt size before sending requests to Claude Mythos 5.2 on Amazon Bedrock. Supported or not?**

The status is unconfirmed, which means token counting for this model on Bedrock wasn't verified either way. The same holds for Claude Fable 5.2. That is different from "not supported," but it is also not a yes.

You may have seen that token counting is GA on Bedrock. That describes the platform in general, and it doesn't settle things for these two models, because Bedrock serves them on the `bedrock-runtime` endpoint only. Before your code depends on a pre-flight token count for either model on Bedrock, verify that it works, and keep a path that doesn't need it.